At a growing logistics startup, the chief architect has persuaded the team to break its single large application into smaller services. Now she needs a written record of that choice for future hires to read, and she is facing a blank document.

The Engineering plugin, listed in the Claude plugin marketplace, includes architecture decisions among its uses. Under the label "Architecture Decision", its listing offers this example prompt:

```
Draft an ADR for migrating our monolith to microservices
```

An ADR is an architecture decision record, a document that captures a design choice. A monolith is one large application, and microservices are smaller separate services, so the example describes the same move that her team is making. The prompt asks for a draft, which gives her a starting text to revise. The plugin's page is claude.com/marketplace/plugins/engineering.